**Embedding the Zoom Video SDK in a Qt app on Linux: is rendering the video into my window all I need to handle?**

No, rendering is one of three items. The Qt/GTK Integration (Linux) example in the Zoom plugin's video-sdk skill (`partner-built/zoom-plugin` in the `anthropics/knowledge-work-plugins` repository) says a native UI app using the Zoom Video SDK for Linux should:

- integrate SDK init/join, meaning initializing the SDK and joining, into the app's lifecycle
- render video into the app's window surface
- handle threading carefully

Your Qt app therefore also has to fit the SDK's init and join steps into its own lifecycle and take care with threads. This guidance applies when the Linux SDK is being embedded into an existing native desktop UI.